**We're about to build an MCP server for our Claude agent. Which transport should we choose, and how does the agent reach it?**

Build it on MCP's streamable HTTP transport, which is the one a server should support for Claude Managed Agents (beta). The SSE transport is deprecated. An existing server that supports only SSE still works through an automatic fallback, but streamable HTTP is the right choice for a new one.

As for reachability, Managed Agents connects in two ways. It can talk to a remote MCP server that exposes an HTTP endpoint, or it can reach a private MCP server through MCP tunnels. You declare the servers on the agent using the MCP connector.